**Q: Our feature branches merge into `develop`, not the default branch. How do I get ultrareview to diff against that?**

Put the branch name after `ultra` at the Claude Code prompt:

```text
/code-review ultra develop
```

Ultrareview, the deeper review that runs in the cloud, normally compares your current branch against the repository's default branch. A branch name passed this way becomes the base for the comparison.

With `ultra`, Claude Code reads a single word as a base branch or a PR number. Longer text that doesn't name a branch or PR is treated as a note attached to the review, so `/code-review ultra check my auth changes` reviews your current branch and has Claude relate the findings to that note. Ultrareview requires signing in with a claude.ai account, among other requirements.